**Q: I've been using Mann-Whitney for two groups with skewed data and ANOVA once there are three or more groups. Does that match what Claude's Data Analyst plugin recommends?**

It does. The statistical-analysis skill in Anthropic's Data Analyst plugin recommends the Mann-Whitney U test for two groups with non-normal data, and it gives skewed metrics and ordinal data as the cases where the test applies. It recommends ANOVA for comparing the means of three or more groups, such as multiple segments or variants. The skill's table of common tests also covers association between categories: when the question concerns two categorical variables, it recommends the chi-squared test.